The `shared` object of `lesson.json`, the material source that Anthropic's `k12-lesson-plan-creation` skill (repository anthropics/k12-teacher-skills) produces at Step 5 (Output), is where Claude is told to register social studies content. The basic keys are:

- `shared.subject`: `"Social Studies"`
- `shared.standard_code` and `shared.standard_text`: the standard, verbatim
- `shared.supporting_question`: one student-facing sentence

Claude also registers `shared.vocabulary`, `shared.misconceptions` and `shared.look_fors`, following the schema in `references/lesson-json.md`.